An accountant preparing accruals may need to know which regular received invoices are absent from wflow.com for a given month, for example rent, energy, licence or service invoices. One Claude skill identifies them and builds an Excel file to serve as the basis for accruals, listing fields such as amount, cost centre, contract and activity. That skill is `missing-recurring-invoices`, from the Wflow plugin.